**Measuring response latency in Claude Code traces**

How soon content began arriving for a Claude Code request differs from how soon the stream opened. In beta tracing, the `claude_code.llm_request` span measures the wait for the stream's first event, which precedes the first token, as `ttft_ms`. Total elapsed time with retries counted is `duration_ms`. For the time to the successful attempt's first content block, Claude Code v2.1.268 or later records a separate value, omitted when a request fell back to non-streaming, called `first_content_ms`.